Binder Gauntlet's steps are independent of one another, according to its guide in anthropics/life-sciences, so several GPUs can run generators and predictors side by side, either on one machine or as cluster jobs (Route B). The only thing to change is the budget sentence in the design brief. The guide says that a day of session time with interface redesign evens out the scores. It adds that only experiments can show whether this produces better binders, which makes the checks matter even more as the search gets stronger.